**Q: Handing our Enterprise Frontier Safeguards bucket over to another engineer next month. What should I preserve from the setup?**

Preserve two things: the entire folder where you ran `customer-bucket-setup-gcs.tf`, and the exact `terraform apply` command with its values. That file creates the Google Cloud bucket for customer-owned storage in Enterprise Frontier Safeguards (beta).

Copy the command early, because the Claude Console shows it only for a limited part of the setup. If you set up in the Console, the command is no longer shown once **Test setup** passes. If you use the Admin API, it's no longer shown once the bucket is activated. Your successor won't be able to read it from the Console after that point.